`anthropic.ToolUnionParam` is an example of a request union in the Anthropic Go SDK. A request union is a struct with one field for each variant, and every such field name starts with `Of`. Only one field can be non-zero, and the SDK serializes that field when calling the Claude API. This value selects the bash tool variant:

```go
tool := anthropic.ToolUnionParam{
	OfBashTool20250124: &anthropic.ToolBash20250124Param{
		Type: "bash_20250124",
		Name: "bash",
	},
}
```